Dev lists his team's memories through Terraform and gets IDs, paths and timestamps, but the text of every memory comes back empty. He suspects the store is broken.

The likely cause is the `view` argument of the `anthropic_beta_memories` data source in the Anthropic Terraform provider (public beta). It decides whether each memory in the response includes its `content`, and it takes two values, "basic" and "full". The default is `basic`, which sets `content` to `null`. To receive the text, Dev sets it to `full`:

```hcl
data "anthropic_beta_memories" "with_text" {
  memory_store_id = "memstore_..."
  view            = "full"
}
```

One limit comes with this choice: with `full`, a page of results holds at most 20 items. When Dev only needs paths or IDs, he can leave `view` out and keep `basic`.